**Design note: a "subject" column for organization activities**

An internal dashboard displays records from the Claude Compliance API feed (`GET /v1/compliance/activities`) and needs one column that names what each activity was about. The field holding that name varies by activity type, so the design uses a lookup table in plain Python.

```python
SUBJECT_FIELD = {
    "org_entra_tenant_linked": "entra_tenant_id",
    "org_entra_tenant_unlinked": "entra_tenant_id",
    "org_external_key_created": "external_key_id",
    "org_domain_removed": "domain",
}

def subject(activity):
    field = SUBJECT_FIELD.get(activity.get("type"))
    return activity.get(field) if field else None
```

*Entra tenants.* When a Microsoft Entra tenant is linked to the organization, the feed records `OrgEntraTenantLinked`, and unlinking records `OrgEntraTenantUnlinked`. In each, `entra_tenant_id` is a string with the directory (tenant) ID, so one field serves both rows of the table.

*External keys.* `org_external_key_created` (object `OrgExternalKeyCreated`) marks the creation of a CMEK external key config. Its `external_key_id` string is the tagged ID of the new config.

*Removed domains.* `OrgDomainRemoved` reports that a domain was removed from the organization. The email domain, such as "example.com", sits in `domain`, which is optional and nullable. The dashboard must therefore tolerate a blank cell for this type.

*Deliberate omission.* `org_domain_add_initiated` (object `OrgDomainAddInitiated`) is not in the table. It records that domain verification was initiated, but unlike `org_domain_verified` and `org_domain_removed` it defines no `domain` field. The function returns `None` for it, and the column stays empty.